**Q: Listing dreams in the Claude API: which endpoint, and what order?**

The beta Dreams API of the Claude API lists dreams with this request:

```
GET /v1/dreams
```

It returns the dreams in the workspace, newest first. A dream is an asynchronous job that uses past sessions to produce a reorganized version of a memory store. The path is the same one used to create a dream, and only the method differs: `POST /v1/dreams` starts a new dream, while `GET /v1/dreams` lists existing ones. Dreams that have been archived are hidden from the default list.